If a set of long-running agent hooks appears to do nothing and reports no error, a missing `python3` is one known cause. JSON is parsed via python3, and in its absence the scripts silently no-op. This behavior belongs to the Claude Code config in Anthropic's GitHub repository anthropics/cwc-long-running-agents, whose hooks list `python3` as a requirement together with `bash` and `git`.